An image that gets regenerated at a fixed web address is a poor thing to send to the Claude API by URL when the model has preserved thinking. Your request text stays identical from turn to turn, yet the API judges a URL file by the bytes it fetched, and new bytes amount to a changed earlier message under the prefix check, which catches history changes that invalidate thinking. The timing of the fix matters: from the very first request, supply the image as base64 or refer to it with a `file_id`.